**A queue that delivers the signup event twice**

At a podcast show-notes service, the message queue occasionally redelivers a "new customer" event, and the worker that registers customers with Anthropic runs again. The developer assumed that the second call would be harmless.

That assumption is unsafe, because `POST /v1/user_profiles`, the call that creates a user profile on the Claude API, is not idempotent. A user profile identifies an end customer so that requests can be attributed to it, and each customer should be registered a single time. The worker should check the customer record first, create a profile only when no `uprof_` ID is stored, and save the returned ID for reuse. With the Python SDK client, and `customer` as the service's own record:

```python
if customer.profile_id is None:
    profile = client.user_profiles.create(
        name="Example Corp",
        external_user_details={"reference_id": "cust-123"},
    )
    customer.profile_id = profile.id
    customer.save()
```

Later requests pass the stored value as `user_profile_id`.